Someone who wants social listening insights from their Brand24 data while chatting with Claude can find an app for that in the Claude marketplace. Access works through simple conversations: the user types a question and Claude responds using the Brand24 data. The marketplace entry carries the tagline "Analyze online discussions" and an "Add to Claude" button, and the app is named Brand24.